# Instructions and memory in a project merge

In Claude Desktop on third-party (3P), **Merge into existing** combines an imported project, called the duplicate, with an existing project of the same name. Instructions and memory notes both come from the duplicate, but they take effect at different times.

Instructions wait for approval. The merge shows the imported instructions in the existing project for review. Claude keeps following the project's own instructions, and it follows the imported ones only after you accept them. A notice on the project's page offers two ways to accept: **Use as is**, or **Review instructions** to edit and save the text. Until you accept, a project that has a project chat opens without its project chat.

The outcome depends on the version when the existing project already has instructions. Claude Desktop 20.10192.0 or later shows the imported instructions for review in that case too. Versions before 20.10192.0 delete the imported instructions during the merge.

Memory notes don't wait. The merge copies the duplicate's notes into the existing project, and new tasks and scheduled tasks use them right away. When both projects hold a note with the same file name, the existing project keeps its own note. From Claude Desktop 20.12914.0, the duplicate's note arrives as well, under a new name such as `contact-2.md`.

Two conditions stop the copy: a Claude Desktop version before 6.6395.0, or a disk that is nearly full. Notes that the merge doesn't copy aren't erased. They stay on the computer, but the app doesn't show them, so ask your administrator to restore them.